# Design note: data sources for a Managed Agents spend panel

This note picks the fields for a panel that shows how close a Claude Managed Agents session (beta) is to its budget. Budgets are enforced against list cost, the session's consumption priced at public list rates.

**Headline figures come from the session object.** It carries both `budget` and `usage`. The panel plots `usage.list_cost`, the consumed list cost, against the budget's `max_list_cost`. It also shows `usage.active_seconds`, the running time on which runtime cost is priced. At session level, that field counts overlapping activity from concurrent threads a single time.

**The gauge must tolerate overshoot.** A session paused at `budget_reached` reports `usage.list_cost` at or slightly past the cap, since the request that crossed it finished before the pause. The panel treats this as normal.

**Thread rows are a breakdown, not a total.** Retrieving a thread returns `list_cost` and `active_seconds` on that thread's own `usage`. Each thread's figures are rounded separately and leave out the session's running-time cost, so adding the rows will not reproduce the session's `list_cost` exactly. Enforcement uses the session figure, and so does the gauge.

**Event-driven refreshes use `session.usage`.** This event is a cumulative snapshot, available in the events list and on the session stream. It holds:

- token totals
- `list_cost` and `active_seconds`
- `server_tool_use` request counts
- the session's `budget`, when there is one

**Web fetches get no counter.** Within `server_tool_use`, `web_search_requests` feeds list cost on a per-request basis and is worth displaying. `web_fetch_requests` reads `0`, because fetch requests have no per-request charge and are not metered, so it cannot show fetch activity.